# WinForms and WPF compared for the Zoom Video SDK on Windows

The Zoom plugin in Anthropic's knowledge-work-plugins GitHub repository includes a UI Integration Guide for the Zoom Video SDK on Windows, and two of its options are C# frameworks: WinForms and WPF. The SDK is native C++, so both options go through a C++/CLI wrapper, a bridge between native code and managed .NET code. The guide states that WPF uses the same wrapper as WinForms and adds WPF-specific handling on top.

The differences sit in the C# code:

| Aspect | WinForms | WPF |
|---|---|---|
| Frame type | `System.Drawing.Bitmap` | `System.Windows.Media.Imaging.BitmapSource` |
| Display property | `PictureBox.Image` | `Image.Source` |
| UI thread check | `InvokeRequired` | `Dispatcher.CheckAccess()` |
| Call onto the UI thread | `BeginInvoke` | `Dispatcher.BeginInvoke` |
| Extra step | None | Bitmap → BitmapSource conversion |

The wrapper hands out a Bitmap. A WinForms form can assign it to a `PictureBox` once the handler is running on the UI thread, while a WPF window needs it converted to a BitmapSource first.

The boundary between shared and framework-specific code shows in the WinForms sample, `videosdk-windows-dotnet-desktop-framework-quickstart`, which has two projects:

- `ZoomVideoSDK.Wrapper` is the C++/CLI bridge. `ZoomSDKManager.h` holds the managed class definition, and `ZoomSDKManager.cpp` bridges native and managed code.
- `ZoomVideoSDK.WinForms` is the C# app. `ZoomSDKInterop.cs` is the high-level C# wrapper, `MainForm.cs` has the UI and event handlers, and `Program.cs` is the entry point.